**Where the Vercel token is applied in Claude Tag**

When Claude uses the Claude Tag Vercel connector to call Vercel's HTTP API, the access token is not injected inside the sandbox. It is supplied outside the sandbox, at the network boundary. The part of the Claude Tag setup that carries out this credential injection for Vercel is called the Agent Proxy.